**`$.theme.clear()` and repeated `$.theme.set` calls remove a message style**

Each `$.theme.set` call from a Claude Code mod replaces the whole theme in the Claude Desktop app's Code tab. A message style therefore disappears when any mod in the session calls `$.theme.clear()`, or calls `$.theme.set` without that `style`. Inside your own mod, send every part of the theme together, as in this JavaScript, where `theme` comes from `makeColors`:

```javascript
await $.theme.set({ colors: theme, style })
```

Also turn off any other mod that sets a theme. Passing `style` requires Claude Code v2.1.329 or later in the Code tab.